`syncClaudeAiSkills` and `syncClaudeAiPlugins` are the two settings that let a user opt out of syncing from claude.ai to Claude Code. The first concerns skills and the second concerns plugins. Setting either one to `false` opts out of that kind of sync. The sync in question brings skills and plugins enabled on a claude.ai account into Claude Code terminal sessions that are signed in with the same account.